**A hole in the usage timeline**

An engineer at an online furniture retailer maintains an internal dashboard that plots Claude activity by day. The chart shows normal data through Monday, nothing for three days, and normal data again from Friday. A colleague mentions having switched something off and on that week.

The pattern matches how the Activity Feed, the Compliance API's record of organization activity events, behaves when the Compliance API is turned off. New activity isn't recorded while it is off. Earlier events aren't deleted, which explains why Monday and the days before it are intact. Once the **Compliance API** toggle is on again, recording resumes from that point, so Friday's events appear.

Calling `GET /v1/compliance/activities` again won't fill the three days, because activity that wasn't captured during the off period can't be recovered. The dashboard can label that range as unrecorded.